**Getting an agent to finish within a time limit**

When an agent built on the Claude API must complete its task in a set number of seconds, the model needs to be told how much time has passed. Opus 5.5, Sonnet 5.5 and Haiku 5.5 have no built-in sense of duration, so one second and ten minutes are not innately distinguishable to them. The fix is to write the time used against the limit at the end of the latest user message ahead of every request. Seeing that count, the model paces itself and usually ends well inside the limit, though a coded timeout is still needed. This signal is called a clock shown to the model.